Soil tests at an agronomy lab finish in stages: acidity first, then nutrients, then trace metals. The developer would like to return each stage as it completes, so that the agent writing fertilizer advice knows where things stand.

A custom tool in Claude Managed Agents (beta, header `managed-agents-2026-04-01`), meaning a tool that the client's code answers, can't send progress while it runs in a session with async tools. Each call has only one result, so the `user.custom_tool_result` is kept for the finished test. Updates along the way go to the agent as a message, for example a `user.message` saying "Acidity for sample 14 is done; nutrients are running." The primary thread reads that message, even when a subagent made the call, so the text should name the sample or job that it concerns.